If a user has just started a Cowork or Claude Code conversation on their machine and it is absent from `GET /v1/compliance/apps/sessions/local`, that absence does not prove capture failed. Fresh sessions and messages usually need up to some minutes before they become visible. The cause is the brief processing delay that applies to local sessions in the Claude Enterprise Compliance API.